**Post-incident review (hypothetical): one replica dropped out after a Console rotation**

*System.* A team runs an MCP tunnel on Claude Platform (research preview) with Docker Compose on three VMs. It was provisioned manually, without programmatic access. Each VM holds a copy of `mcp-tunnel/` and uses the same tunnel token and certificates, which is valid because those credentials work on all replicas.

*Timeline.* An engineer clicked **Rotate token** on the tunnel detail page in the Claude Console and updated two VMs. The third was left for the next morning, and it rebooted overnight. Its cloudflared container, which forwards incoming requests to the tunnel proxy, could not reconnect.

*Cause.* The Console button invalidates the current token immediately. From that click until a host has the new `TUNNEL_TOKEN` and a restarted cloudflared, a crash or reboot leaves that host unable to reconnect.

*Recovery.* The compose file takes `TUNNEL_TOKEN` from the host environment and defines no default, so the variable had to be exported again after the reboot. From inside `mcp-tunnel/`, the engineer used the value copied from the Console:

```bash
export TUNNEL_TOKEN='eyJ...'
docker compose up -d cloudflared
```

The team then verified end to end by calling an upstream MCP server from Anthropic's side. Their deployment includes the sample server, routed at `https://echo.<your-tunnel-domain>/mcp`.

*Actions.*

1. Update every host promptly after the click, in the same working session.
2. Record the other rotation method in the runbook. Deployments with programmatic access increment `--token-version` and re-run the setup component instead of using the button, and they finish with the same export and cloudflared restart.